**The `env` option in the Claude Agent SDK**

`env` is the Claude Agent SDK option that sets environment variables for the Claude Code process, the subprocess that runs your session. Its behavior depends on the SDK language. In TypeScript, the object you supply replaces the subprocess environment. In Python, the SDK merges your values over the inherited environment, and where a name appears in both, your value overrides the inherited one. Leaving `env` unset gives the same result in both languages: the subprocess inherits your environment.

```python
from claude_agent_sdk import ClaudeAgentOptions

# Inherited variables stay; this one is added or overridden
options = ClaudeAgentOptions(
    env={"ANTHROPIC_BASE_URL": "https://gateway.example.com"},
)
```